**Q: I like fixed thinking budgets because they feel like a cost dial. Any reason not to keep choosing them for Claude wherever they're accepted?**

Yes. Extended thinking (`thinking.type: "enabled"` with `budget_tokens`) is deprecated, and only two cases justify it. The first is needing thinking from a model that rejects adaptive thinking. The second is maintaining code that already sets a budget, for as long as it takes you to migrate it. Everything else on the Claude API should use adaptive thinking, and that includes any model that accepts both modes. You keep a dial on those models: adjust effort to control how deep the reasoning goes and what it costs.